# Design Review: Client Credentials Proposed for an Interactive MCP Client

**Proposal under review.** "Our desktop app is a Model Context Protocol (MCP) client. A user opens it, connects to an MCP server and approves access to their own data. We plan to implement the OAuth Client Credentials extension for this."

**Reviewer comments**

*Comment 1: The core specification already covers this case.* What the proposal describes is a user interactively granting an MCP client permission to access a server on their behalf. The authorization framework in the core MCP specification, which is built on OAuth 2.0, handles exactly this common case. Standard interactive user authorization needs no extension.

*Comment 2: The chosen extension solves a different problem.* OAuth Client Credentials is for machine-to-machine authentication. It uses the OAuth 2.0 client credentials flow, and it involves no user interaction. In this app a user is present and is the one granting permission, so the extension does not match the scenario.

*Comment 3: Extensions are for cases the standard flow does not fit.* MCP authorization extensions add capabilities beyond the core specification, and they target specific real-world scenarios in which the standard OAuth 2.0 authorization code flow is not the right fit. Nothing in the proposal points to such a scenario.

**Requested change.** Remove the extension from the plan and implement the core MCP authorization framework for the desktop app.

**Note for later.** If the team adds an unattended background service that accesses the same server, OAuth Client Credentials becomes the recommended option for that component, provided that its MCP client explicitly supports the extension.